When a team first built the test suite for their Claude-powered translation widget, they chose to display only quality scores. Now they want faster responses, and the timing figure appears nowhere in their tracked columns.

For a hillclimb, the loop of changing an app and rerunning a fixed eval, the goal forces the column. The loop keeps its settings in `_state.json`, where `perf_fields` lists the performance fields. If the goal is latency, `latency_s` must be in `perf_fields`. If the goal is cost, `cost_usd` must be there. This holds whether or not the field was picked as a display column when the eval was built. The translation team therefore adds `latency_s` to `perf_fields` once they settle on cutting latency, so that the number they are trying to lower is tracked from round to round.